**Permission object: `action`, `resource_id`, `resource_type`**

`action`, `resource_id` and `resource_type` are the three string fields of each permission object in the `data` array returned by the Claude API's List Compliance Role Permissions endpoint. `action` states the action permitted on the resource. `resource_id` is the identifier of the resource that the permission applies to. `resource_type` gives the type of that resource. One such object looks like this:

```json
{
  "action": "claude_code",
  "resource_id": "a1b2c3d4-e5f6-4789-a012-3456789abcde",
  "resource_type": "organization"
}
```